The advisor tool is a Claude Platform tool that brings two models into one piece of work. One is the executor model, which is the faster of the two. The other is the advisor model, which has higher intelligence and supplies strategic guidance. That guidance comes mid-generation, while the executor's output is still being produced, not as a step before or after it.